**What invalidates the prompt cache in Claude Code**

Claude Code sends the whole conversation to the model on every request. Prompt caching keeps this affordable: when a request begins with exactly the same tokens as a recent one, the server reuses its saved state and only prefills (reads and computes) the new part. Lydia Hallie's article "Maximizing the value of your Claude Code sessions", published August 14, 2026, lists the actions that discard that saved state.

Switching models is the first. Each model has a cache of its own, so after `/model` the next turn prefills the entire conversation at full price. The opusplan setting is included, because it changes models every time the user enters or leaves plan mode. The effort level, which controls how much the model thinks per turn, is part of what the cache is keyed on, so `/effort` has the same consequence. For this reason both commands ask for confirmation when used in the middle of a conversation.

Fast mode also belongs to the key. Enabling it partway through re-prefills the conversation at fast mode prices, so Hallie advises turning it on at the start if it will be used. Turning it off again costs nothing as far as the cache is concerned.

The `/compact` command replaces the conversation with a shorter summary, after which nothing in the conversation matches the cache, although the system prompt in front of it survives. Producing the summary is cheap while the old conversation is still cached, which makes compacting much less expensive before a long break than after one.

Hallie does not conclude that models or effort levels should never be changed. Her point is about timing: the start of a session and the moment right after `/clear` are cheap, and the middle of a long conversation is expensive.